**Q: My understanding is that the On-Call Kit's test-failure playbook also covers tests that never ran, not only tests that went red. Is that correct?**

Yes. The example triage reference `test-failures.md` in Anthropic's On-Call Kit (`anthropics/oncall-kit`) lists four symptoms, and one of them is tests that should run but silently do not. It describes that case as a coverage gap and calls it "the quiet one". The other three symptoms are tests failing across unrelated PRs rather than on just one branch, a single test flaking at an elevated rate, and CI that is green locally but red in the pipeline, or vice versa. This list is fictional example content, which a team replaces with references drafted from its own incident history.